Three Plugins API symptoms in a Claude Enterprise organization can share a cause: encrypted version fields such as `description` reading `null`, uploads or downloads failing with `400` and `cmek_key_network_blocked` or `cmek_key_disabled`, and library marketplace plugins that cannot be deleted. When they stem from an unavailable key, one fix clears them all, which is to restore the customer-managed encryption key.